The `k12-lesson-differentiation` skill picks the format of its ELA student materials by lesson strand. A reading lesson gets a reading guide with text excerpts if needed, annotation prompts, comprehension tasks and a response prompt. A writing lesson gets a writing frame with a mentor text excerpt (if the lesson has one), a planning organizer and drafting space with scaffolds. A combined lesson gets reading tasks followed by writing tasks, with scaffolds faded according to the skill's rule R7.